**Our cleanup script reads `id` from the delete-memory-store response. That's still the right field, isn't it?**

The field still holds the value you want, but it is deprecated, so switch the script to `memory_store_id`. The Claude API's beta Delete a Memory Store endpoint returns a `BetaManagedAgentsDeletedMemoryStore` object in which two string fields contain the deleted store's ID, a `memstore_...` identifier. One is `memory_store_id`, the field to use. The other is `id`, which is marked deprecated in favor of `memory_store_id`.

Both fields refer to a store that is gone: after `DELETE /v1/memory_stores/{memory_store_id}` succeeds, the store and all its memories and versions are no longer retrievable.